With a workshop two days away, Kwame is typing out sample tickets by hand for an agent that handles requests at an internal IT help desk. He has six records and needs many more.

The fastest path in Anthropic's agent-sdk-workshop repository is to borrow. Each breakout, the workshop's term for an agent built around one use case, keeps its mock data as JSON files in a `data/` directory. Kwame picks the existing breakout closest to his idea, which for help-desk tickets is customer-support, and copies its files into his own:

```bash
cp 02-breakouts/customer-support/data/*.json 02-breakouts/my-agent/data/
```

The copy is a starting point. He then edits the content so that it describes his own scenario, including the edge case he wants the agent to catch.